A resourceful developer at a used-camera marketplace wants a backup of an invisible note before touching the security sign-off it hangs on. His ideas are to export a report, and failing that, to fetch the text with a script.

Both routes are closed. On the Security posture page in claude.ai, an attestation's comment can be hidden because of the organization's data-handling settings, if it was saved before those settings applied. Such a comment cannot be read by anyone in the organization on the page itself, in the report downloaded from the page, or through the Compliance API.

The comment is still stored, though, and clearing the attestation would delete it with no way back. Saving again can delete it too in some cases. He should make no change and contact his Anthropic account team.